Lena is a freelance developer who pays for Claude. She has built a hosted server with birdwatching data and also a plugin, and she is unsure whether her plan lets her publish either one. She also suspects that the two might have different eligibility rules.

The developer portal at claude.ai/directory/manage accepts submissions to Claude's directory from anyone on a paid Claude plan, and any paid plan qualifies. The directory's plan, role and organization requirements are identical for connectors and for plugins, so Lena checks them once and the answer applies to both of her projects.

The submissions themselves still differ. For the hosted server, which is a remote MCP server, she selects **Submit new** and chooses **MCP connector** to have it listed in the Connectors Directory. The plugin goes through the plugin submission process instead.